No tokens are needed and no third-party service is involved when running one particular localhost chat for Claude Code, and that chat comes with no access control either. These three conditions apply to Fakechat, the iMessage-style test plugin found in the Claude plugin marketplace on claude.com, which exists for testing the channel notification flow.